# Timeline of a recorded session in the Zoom Video SDK for Web

This sequence walks through one illustrative session, using the calls shown in the cloud recording guide of the partner-built Zoom plugin in Anthropic's knowledge-work-plugins repository.

**Before the session.** Two conditions must already hold, according to the guide: the Zoom account has cloud recording enabled, and the user holds recording privileges, typically as host or manager.

**After joining.** The app fetches the recording client, the object on which the cloud recording methods are called.

```javascript
const recordingClient = client.getRecordingClient();
```

**While the session runs.** A listener for `recording-change` keeps the interface current. The payload's `state` takes one of three values, and the guide maps each to an indicator:

```javascript
client.on('recording-change', (payload) => {
  const { state } = payload;
  
  switch (state) {
    case 'Recording':
      showRecordingIndicator();
      break;
    case 'Paused':
      showPausedIndicator();
      break;
    case 'Stopped':
      hideRecordingIndicator();
      break;
  }
});
```

**If a consent request arrives.** With individual recording enabled, a participant who is asked to consent replies with `await recordingClient.acceptIndividualRecording()` to agree, or with `await recordingClient.declineIndividualRecording()` to refuse.

**At a break.** The recording is paused, and later resumed, with a pair of awaited calls. The 'Paused' case above shows the paused indicator, and the 'Recording' case shows the recording indicator.

```javascript
// Pause
await recordingClient.pauseCloudRecording();

// Resume
await recordingClient.resumeCloudRecording();
```

**At the end.** When the event reports 'Stopped', the handler hides the recording indicator.